An engineering manager supports a team that uses Claude Code, Anthropic's agentic coding tool. One developer is tired of scrolling a long catalogue of add-ons, another wants code-volume telemetry split by model, and a tester drives the browser through Claude in Chrome. The manager asks which release touched these areas.

Claude Code 2.1.172 covered all three. It added a search bar that appears when browsing a marketplace's plugins in `/plugin`, so the first developer can search the list. It added a `model` attribute to the `claude_code.lines_of_code.count` OTEL metric, which gives the second developer a model value on the lines-of-code count. For the tester, it improved Claude in Chrome tool loading: browser tools load in a single batched call instead of one call per tool.